When the path of a memory in a Claude API memory store changes, code that fetches, updates, or deletes that text document can keep using the reference it already has. These beta operations address a memory by a value that is unaffected by path changes: the memory's ID. In Retrieve a Memory, that ID is passed as the `memory_id` path parameter and looks like `mem_...`.